Prompt injection, the hiding of malicious instructions in web content to redirect an AI agent, is "a moving target" in Anthropic's words. The company says that it keeps hunting for new attacks and builds what it learns into each model it releases. For people using its Claude in Chrome browser extension, Anthropic recommends starting on sites they trust.